**Invalid vault credentials at session creation**

An invalid vault credential does not stop a Claude Managed Agents session from being created. A vault is the store of credentials that Anthropic manages for you, and it is attached through `vault_ids` on session create:

```json
{
  "agent": "agent_abc123",
  "environment_id": "env_abc123",
  "vault_ids": ["vlt_abc123"]
}
```

If `vlt_abc123` holds a credential that is invalid for an MCP (Model Context Protocol) server the agent declares, this request still succeeds. The authentication failure is described in a `session.error` event.